**Q: Am I right that the oncall-kit merge-queue example runs its first checks in a fixed order and lets you quit early?**

Yes. The example merge-queue triage reference in Anthropic's anthropics/oncall-kit repository, which holds fictional content, heads its list "First checks (in order — stop when the timeline explains the symptom)." The order is:

1. Depth versus throughput of the queue.
2. Whether the PR at the head of the queue is stuck.
3. The timeline of what changed in the window.
4. A merge wave check, which asks whether a burst of commits accounts for the symptom.

Once the timeline explains what you are seeing, the reference says to stop checking.